**A key clean-up script loses its last step**

Ingrid, who administers her company's Claude Platform organization, wrote a Ruby script in mid-December that lists administrative keys and deletes the stale ones. She is about to upgrade the Anthropic Ruby SDK from 2.21.0 to 2.24.0.

The delete step will not survive the upgrade. Version 2.21.0 (2026-12-14) added reading, updating and deleting Admin API keys. It also added listing Admin API keys, filtering the API key list by type and by principal, and `key_type`. One week later, version 2.24.0 (2026-12-21) removed the endpoint that deletes Admin API keys.

Only the delete endpoint was named in that removal. Ingrid takes the delete call out of her script and keeps the inventory part, which lists Admin API keys and filters the API key list by type and principal.